The **Enable computer use** toggle in Claude Desktop, found under **Settings > Capabilities**, has to be on before you ask Claude in the Code tab to control your screen. On macOS, two system permissions are required as well: Accessibility, which lets Claude click, type, and scroll, and Screen Recording, which lets Claude see what's on your screen. On Windows, setup is complete once the toggle is on.